**Q: New to Claude Code mods. What's the minimum I pass to send a single prompt to a model, and where do instructions like "act as an editor" go?**

Call `$.model.complete` from a hook, where `$` is the mods API object that every hook receives first. Pass two fields: `model`, the model to ask, and `prompt`, which becomes the user message. Instructions such as a role or an output format go in the optional `system` field, which becomes the system prompt.

```javascript
const r = await $.model.complete({
  model: 'haiku',
  system: 'Act as an editor. Reply with the corrected text only.',
  prompt: e.args,
})
```

Here `e.args` is the text typed after a command name in a `command.run` hook. Other options include `maxTokens`, `timeoutMs` and `effort`. Check `r.isAnswered` before reading `r.text`, which exists only when the model answered.